**Q: What can the Claude Code sign-in token for an Enterprise Admin Console org actually do? Run models?**

It can't run a model. When a developer signs in to the organization from Claude Code in the terminal and approves in their browser, Claude Code receives a token that reads two things: the developer's profile, and the Claude Desktop configuration that applies to that developer. Your **Connection** settings are part of that configuration, so the token can read them too.

Claude Code uses the token to download the developer's settings from `api.anthropic.com`. Model requests take a different route: while the terminal uses your connection, they go to your provider or gateway, or to the provider's base URL if you set one.